**A florist's credit balance drops overnight**

Marisol runs a flower shop and asked Claude for a Home Screen tile that suggests a daily arrangement. She hit her plan's usage limit on Tuesday and left the app closed, yet her balance of paid credits kept shrinking.

The tile is a Claude-made widget, a beta feature of Claude for iOS on the Pro, Max, and Ultra plans. Past the plan's limit, four things draw on usage credits when credits are turned on: new widgets, changes to widgets, answers a widget gets from Claude, and safety checks on a widget's actions. This happens even while the Claude app is closed. With auto-reload turned on, more credits can be bought as well.

If Marisol had no credits, her widget would stop getting suggestions and say "Usage limit reached," the message shown by a widget that asks Claude past the limit without credits.